**I never enabled deletion protection, so teardown is one command, right?** *I'm scripting cleanup for a demo Claude agent and environment built with the Anthropic Terraform provider.*

It takes two Terraform commands and an edit. The Anthropic Terraform provider (in beta) has deletion protection on by default, whether or not you wrote it, and `terraform destroy` halts with an error while it's active.

First, add this line to each resource block, here both the `anthropic_beta_environment` and the `anthropic_beta_agent`:

```hcl
deletion_protection = false
```

Then apply that edit, and only afterward destroy:

```bash
terraform apply
terraform destroy
```

The order matters: `terraform apply` comes after the edit and before `terraform destroy`.